**What to expect, and what to edit, when the chart is installed afresh**

Helm's history is erased when the sandbox chart of self-hosted Claude Managed Agents is reinstalled on GKE, while network policies, volumes, and sandboxes carry over. Sessions go without new sandboxes for the duration. Old policies aren't cleaned up, which rules out changing `egress` or `gke` values at the same time. Your edits are narrow: make sure that `image.tag` or `image.references`, where present, matches the server's release, and take out one setting if you added it, `gke.sandboxAPIVersion`.